**Q: Our org enforces Domain Restricted Sharing. If we put a load balancer in front of Claude Gateway on Cloud Run, that gets us past the invoker IAM check, doesn't it?**

It does not; a load balancer does not bypass the IAM check. In the anthropics/claude-code Terraform example (`examples/gateway/gcp/terraform/`), the fallback for that check is `allow_unauthenticated = true`, which grants `allUsers` `run.invoker`. That is fine on a normal org, but Domain Restricted Sharing orgs reject `allUsers`, so set it to `false` in yours.

Use the preferred setting instead, `invoker_iam_disabled = true`, which needs no `allUsers` binding and works under Domain Restricted Sharing. If org policy blocks both paths, use the GKE track rather than Cloud Run.